Marta Kowalczyk coordinates a small choir that has been invited to sing in a village two countries away. Before she commits, she wants to work out how a group could reach such a place at all, and she would like help with that inside Claude.

The Claude marketplace on claude.com has a plugin aimed at this question. It is called Rome2Rio, and its tagline reads "Discover how to get anywhere". The listing states: "Rome2Rio helps you figure out how to get anywhere in the world." That claim covers a remote village as much as a capital city.

To add it, Marta opens the Rome2Rio page at https://claude.com/marketplace/plugins/rome2rio and selects the "Add to Claude" button, which opens in a new tab.